**Our database layer skips blank fields when saving Claude's replies. Could that explain prefix check failures after we reload a chat?**

It could. A thinking block whose text is empty still has to go back with its assistant turn, exactly as the Claude API returned it. Skipping such blocks is a known cause of failed prefix checks on models with preserved thinking, such as Claude Opus 5.6. That check fails when content before a thinking block changed, or when a block between others was left out or moved.

Look at the reload step as well. Rebuilding a saved conversation is a separate cause of failures and has a fix of its own, so restoring the empty blocks might not be all you need to do.